The BoldTrail plugin for Claude lets a user see who in their BoldTrail database is showing buying or selling intent. The signals it covers are hot leads, new registrations, property views, questions, and showing or valuation requests. The plugin is meant for real estate agents, team leads and brokers, who ask for this information in plain language.